**Claude Fable 5.2 costs more per input token than Claude Opus 4.6, so its prompt cache reads must cost more too, correct?**

Actually they cost less, because the cache read percentage depends on the model. On Claude Opus 4.6 a read is billed at 10% of base input, which is $0.50 per million tokens on a $5 base. Claude Fable 5.2 bills reads at 2.5% of its $8 base, or $0.20 per million tokens. The 2.5% rate also covers Claude Mythos 5.2, Claude Fable 5.1, and Claude Mythos 5.1. A third group pays 5%: Claude Opus 5.6, Claude Opus 5.5, Claude Sonnet 5.6, and Claude Sonnet 5.5. Look up both the base input price and the read percentage for each model that you compare.